**A rescan does not hide the last finished result**

Suppose a Plugin version in a Claude Enterprise organization was scanned to completion and a second scan of it is now running. The Plugins API continues to report the most recent scan that completed, not the one in progress. If the outcome of the scan cannot be read at the moment, the API reports the status `errored` in its place. Both behaviors belong to the Plugin object's `content_scan` field and its `status` value. Claude Console organizations and organizations with HIPAA readiness enabled do not have this API.